**`Anthropic::Client.new` with no credential argument (Ruby)**

`Anthropic::Client.new`, called without a credential, searches five places and uses the first match. In the Anthropic Ruby SDK release for Claude API version `2026-10-21`, the order is the same as before: `ANTHROPIC_API_KEY`, `ANTHROPIC_AUTH_TOKEN`, `ANTHROPIC_PROFILE`, the workload identity federation variables, and the active profile on disk.

```ruby
client = Anthropic::Client.new
```

What changed is the handling of empty values. An empty `ANTHROPIC_API_KEY` or `ANTHROPIC_AUTH_TOKEN` now counts as unset, where earlier versions let an empty `ANTHROPIC_API_KEY` hide the token and everything after it.